Started a tracker in Claude Sheets. Can I continue it in Asana or something similar?

Asana is one of the tools where you can carry the work on. In its November 10, 2026 announcement of the Claude Sheets beta, in which Claude builds a spreadsheet from a prompt, Anthropic said that users can continue in tools including Airtable, Asana, monday.com and Smartsheet. The list is introduced with "including", so those four are named examples. Anthropic mentioned these tools next to the options for people who need all of Excel, which are exporting to .xlsx or CSV and using Claude for Excel.